**Stop Work endpoint, Claude API: which IDs go in the URL?**

Two, and both are strings. The path of the beta Stop Work endpoint is:

```
POST /v1/environments/{environment_id}/work/{work_id}/stop
```

`environment_id` names the self-hosted environment, and `work_id` names the work item in that environment that you want to stop. A work item is a unit of work that the environment worker executes in a self-hosted sandbox. Both values are path parameters, so they belong in the URL and not in the JSON body. The body holds only the optional `force` boolean. With shell variables, the full Claude API address is `https://api.anthropic.com/v1/environments/$ENVIRONMENT_ID/work/$WORK_ID/stop`.